Two plugin catalogs, one script: that was Hana's plan at a publishing house. Her script would read an argument, decide which catalog was asking, and return the matching token. It also couldn't reach the internal server that issues tokens.

Both problems come from how Claude Desktop on 3P runs a marketplace credential helper, the executable that supplies a plugin marketplace's token. The helper gets no arguments and isn't told which marketplace it runs for. Hana therefore writes a separate helper for each credential and points each entry's `credentialHelper` at the right one.

As for the network, the executable receives `HTTPS_PROXY` and `HTTP_PROXY` values chosen for the marketplace's host. Her token server needs a different proxy, so she sets that proxy inside the executable itself.